**Getting more consistent SQL from Claude**

A developer who converts plain-language questions into SQL may want Claude's queries to be more accurate and more uniform in structure, particularly when the questions are complex. One approach is to place several sample questions in the prompt, each followed by its correct SQL, so the model sees how a response should be structured. This technique is called few-shot learning. Anthropic's Claude Cookbook applies it in "Text to SQL with Claude", a guide published September 23, 2024, which runs on `claude-sonnet-5-5` with the Anthropic Python SDK. The improvement is described as possible rather than guaranteed.